**Updating claude-for-msft-365-install**

The `claude-for-msft-365-install` plugin, which configures the Claude Office add-in to call an organization's own cloud, is updated to its latest version with one command:

```bash
claude plugin update claude-for-msft-365-install@claude-for-financial-services
```

The update applies only after the session is restarted. Running the setup wizard `/claude-for-msft-365-install:setup` again is not a routine part of updating; it is needed only when the add-in's manifest has to be regenerated with new options.